A GIS technician runs a small server on her laptop that exposes her map layers to Claude Desktop. It worked last month. Now Claude acts as though the server were not there, although she changed nothing.

Her server is a member-added connector: a local MCP server, MCP being the open standard it uses to talk to Claude. In Claude for Government, the **Let members add their own connectors** switch controls these. It is off by default, and while it is off, Claude Desktop ignores connectors that members already added under **Developer**. A tenant administrator or organization owner can turn it on in the admin portal, on the **Config** page under **Integrations**. With the switch on, members add connectors of their own in Claude Desktop as local MCP servers under **Settings**, then **Developer**. The switch applies to Claude Desktop only.